# Design note: continuity at the top of the MCP project

In the Model Context Protocol (MCP) project, Lead Maintainer is the founding role. It is held for life, and nobody advances into it from another rung of the contributor ladder. A Lead Maintainer has everything a Core Maintainer has, both duties and privileges, plus three further powers: a veto, the appointment and removal of Core Maintainers, and the ability to act alone.

**Trigger.** When a Lead Maintainer leaves for any reason, succession begins on their written notice. If they are unable to give notice, it begins when the remaining Lead Maintainers or the Core Maintainers determine that the person cannot continue serving.

**Case 1: at least one Lead Maintainer remains.** The remaining Leads appoint the successor and keep governing until the appointment is made. With more than one remaining, they decide by majority vote.

**Case 2: no Lead Maintainer remains.** The Core Maintainers appoint a successor by majority vote within 30 days. Until a new Lead is in place, the project operates by a two-thirds vote of Core Maintainers. The two thresholds are separate: a majority fills the seat, and two-thirds runs the project in the interim.

**The fallback body.** Planning succession is already among the Core Maintainers' standing duties. They also steward the roadmap and design principles with long-term restraint in protocol evolution, settle contested and cross-cutting technical questions and governance matters, represent MCP externally and monitor community health. They meet every two weeks and attend Steering Group meetups.